The owner of a wine-pairing chatbot is happy with its recommendations and has one rule for the engineer asked to make it feel quicker: nothing about the quality of the advice may be given up. The engineer needs changes that touch the wait and leave the model's ability alone.

On the Claude API, that describes request and display settings, a group of three latency levers: prompt caching, streaming and thinking display. Their aim is to shorten the wait, or the part of the wait that anyone sees, without changing what the model can do. This sets them apart from tradeoffs such as effort or model choice, which exchange dollars, capability or answers for seconds.

The engineer tests these three before anything else when nothing sets another order. They still need an eval run, because no kind of latency lever is exempt from one.